**Keeping a launcher's gateway token fresh on a Mac**

An administrator who wants Claude Desktop on 3P Code sessions to survive token expiry begins with a command that outputs only a new gateway token and never asks for input. Its full path goes in the device's Claude Code managed settings (the path below is a placeholder):

```json
{ "apiKeyHelper": "/full/path/to/command" }
```

Permissions on that command, on the settings file, and on their folders must restrict changes to root. The corporate launcher that starts Claude Code also exports `CLAUDE_CODE_LAUNCHER_RUNS_API_KEY_HELPER=1`. The arrangement applies to macOS, from Claude Desktop 18.35363.0 onward, with a gateway whose address uses HTTPS.